Priya runs tooling for a small game studio and doesn't want to register an OAuth app just so engineers can reach their repositories from Claude. Everyone already works with GitHub from the terminal.

In Claude Desktop on 3P (third-party), she can leave `clientId` out of the GitHub entry in `managedMcpServers`. Pressing **Connect** then asks whether Claude may use the person's GitHub CLI (`gh`) sign-in.

Claude gets all of that sign-in's access, within three settings on the entry: `toolsets` (which github-mcp-server toolsets are enabled), `readOnly` (no write tools at all) and `toolPolicy` (rules for approving tools). Those are the settings Priya uses to narrow what Claude can do. A `scope`, or a `host` with a port, needs a `clientId`, and older app versions drop an entry without one.